**How do I stop colleagues' sessions from reaching my CI test runner?**

*My test runner shares a machine with the Claude login that my script uses, and that makes me a bit nervous.*

Start the runner with `--lock-to-account <email>`, and give it the email address that `claude -p` is signed in with on that host. The lock keeps other people's sessions away from the host's Claude sign-ins. Pass it when you start the runner for a test environment, along with `SELF_HOSTED_RUNNER_ENVIRONMENT_SECRET`, the secret that registers the runner into the environment. This applies to Claude Code self-hosted environments, where cloud sessions run on a runner image you maintain. They're in public beta on Team and Enterprise plans.